**Questions and Answers: How Law&Company Approaches Accuracy in SuperLawyer**

*What is SuperLawyer, and why does accuracy matter for it?*
Law&Company of South Korea built SuperLawyer on the Claude Platform, and Anthropic's case study describes it as the country's first AI legal assistant. It helps lawyers get through legal research and document preparation in less time, and it is meant to stay highly accurate on sensitive legal work. Since that work touches citizens' fundamental rights, minimizing AI hallucination was crucial for the company.

*How does the product ground its answers?*
Law&Company implemented a Retrieval Augmented Generation (RAG) system, which allows Claude to reference relevant legal data before it responds. Claude's function-calling capabilities help organize information in the sequence that each unique user request needs.

*Does Law&Company draw on expert legal content?*
It secured an exclusive supply contract with Park Young Sa, which the case study calls South Korea's leading legal publishing house. The partnership was expected to improve response quality and reliability by making use of expert legal content.

*Is there a feature aimed at citations?*
Yes. Law&Company implemented a citation appropriateness evaluation feature to mitigate hallucination, as part of its focus on rapidly advancing the service to reduce it.

*Did faster responses cost accuracy?*
According to the case study, they did not. Improvements that included adopting Claude 3.5 Sonnet cut response times by over 40%, and high accuracy was maintained.